`anthropic-user-profile-id` must be absent from every message read that goes to the beta Safety Cases API on Claude Platform on AWS or Claude Models on Google Cloud (Anthropic managed). Any read that includes the header fails. Adding it does not unlock a flagged message that was sent with a user profile, since those messages are not readable through the API on these two platforms.